Screen sharing in the Zoom Video SDK for Web starts from either an HTMLVideoElement or an HTMLCanvasElement, and the code has to pick the right one before calling `stream.startShareScreen()`. The video element is correct when a check on the media stream returns true, and the canvas element is correct otherwise. Among its practical rules, the singleton hierarchy guide in the Zoom plugin names that check as `stream.isStartShareScreenWithVideoElement()`.

```javascript
if (stream.isStartShareScreenWithVideoElement()) {
  await stream.startShareScreen(videoElement);
} else {
  await stream.startShareScreen(canvasElement);
}
```